Dreams gained three supported models on October 1, 2026: Claude Opus 5.5, Claude Fable 5.1, and Claude Sonnet 5.5. The feature belongs to Claude Platform, and it was labeled a research preview when the support was announced. A developer who wanted to use Dreams with any of those three models could do so from that date.